**We rotated storage keys and every document link in old chats changed. Did we just lose all the earlier thinking?**

Not if the files themselves are the same. The Claude API's preserved-thinking prefix check confirms that the conversation before a replayed thinking block is unchanged, and a rotated or re-signed URL for an image or document passes it on one condition: the new URL must serve the same bytes as the old one.

So the thing to verify after your rotation is the content behind each link. If the migration only produced new signatures or addresses, the earlier thinking blocks are unaffected by it. If it also re-exported a PDF or recompressed an image, the bytes differ and this allowance no longer covers that file.